How does a construction firm's bidding tool get a tender document from local disk onto Claude Platform? The developer started assembling a multipart request body by hand and wants something shorter.

The Anthropic Java SDK takes files through the `com.anthropic.core.MultipartField` class. The developer opens the PDF as a stream, wraps it in a `MultipartField<InputStream>` with the content type `application/pdf`, places that in `FileUploadParams`, and calls `client.files().upload(params)`. Here `client` is an `AnthropicClient`.

```java
import com.anthropic.core.MultipartField;
import com.anthropic.models.files.FileMetadata;
import com.anthropic.models.files.FileUploadParams;
import java.io.InputStream;
import java.nio.file.Files;
import java.nio.file.Paths;

FileUploadParams params = FileUploadParams.builder()
    .file(
        MultipartField.<InputStream>builder()
            .value(Files.newInputStream(Paths.get("/path/to/file.pdf")))
            .contentType("application/pdf")
            .build()
    )
    .build();

FileMetadata fileMetadata = client.files().upload(params);
```

The call returns a `FileMetadata` object. Both it and `FileUploadParams` belong to the `com.anthropic.models.files` package.